A ferry operator's timetable assistant is about to launch on Amazon EKS. The lead developer wants the pod to sign in to the Claude API from a token file and is drafting a list of access to request from the infrastructure team.

The feature is Workload Identity Federation (WIF) with an EKS projected service-account token. Kubernetes natively projects an OIDC-compatible token into the pod, and the Anthropic SDK reads it from a file path. The underlying mechanism is the same as for WIF with Kubernetes.

The general prerequisites are familiarity with WIF concepts, an attached IAM role for the workload, the `aws` CLI or an AWS SDK in the workload, and permission to create service accounts, federation issuers and federation rules in the Claude Console. This path adds two more: an EKS cluster with an IAM OIDC provider enabled, and `kubectl` access to it. It works only inside a pod.